**Q: We haven't picked a cloud yet. If we build on the Messages API, will restricting Claude's web tools to certain sites narrow our choices?**

Five platforms offer it. Web domain restrictions in the Messages API, set through `allowed_domains` or `blocked_domains` on the `web_search` or `web_fetch` tool, are Available for all models on:

- the Claude API
- Claude Platform on AWS
- Claude Models on Google Cloud (Anthropic managed)
- Claude Models on Google Cloud (Google managed)
- Microsoft Foundry

The picture changes if you later adopt Managed Agents. There the feature is in Beta and is listed only for the first three platforms above. For the Google managed offering and Microsoft Foundry, the Messages API is the only API listed.